**If the feed shows `org_ip_restriction_created` for a range, I can assume that range was being enforced from then on, right?**

Not from that event alone. In the Compliance API feed (`GET /v1/compliance/activities`), this activity has an optional `ip_range` field holding the range added to the organization's IP allowlist, such as "192.0.2.0/24". The range is not enforced while it is inactive or while the IP allowlist is turned off. A second optional field, `ip_range_active`, covers the first condition at the moment of creation: `true` means the range was active when added, and `false` means it was saved but inactive. Older records carry less detail, since both fields are absent for activities recorded before the fields were added.